# Predict the output: reading per-member cost rows

Read this Python SDK program, written for a Claude Enterprise organization, and answer each question before looking at the answer. It calls the cost endpoint of the Usage and Cost Analytics API.

```python
cost_rows = client.beta.organization.analytics.cost.list(
    starting_at="2026-06-01T00:00:00Z",
    actor_types=["user_actor"],
    group_by=["actor"],
    limit=1000,
)

for cost_row in cost_rows:
    actor = cost_row.group.actor
    if actor is not None and actor.type == "user_actor":
        print(f"{actor.user_id}: {cost_row.cost.amount}")
```

**1. How many lines are printed for a member who worked on twelve days in June?**
One. The query sets no `time_bucket_width`, so each member has a single row.

**2. Whose line is first?**
The line of the member who spent most, since the default order is highest spend first.

**3. What changes if `time_bucket_width="1d"` is added?**
That member now produces twelve rows, one for every day with usage, and `cost_row.starting_at` dates each of them.

**4. Which rows does the `if` statement pass over?**
Those where `cost_row.group.actor` is `None` or has a `type` other than `"user_actor"`.

**5. How could the output show an email address?**
Print `actor.email_address`. Rows identify the member by both `group.actor.user_id` and `group.actor.email_address`.

**6. Does the program reveal who is about to be blocked by a spend cap?**
No. It reports spend over a date range and so narrows down whom to inspect. The cap that applies to a member comes from the Spend Limits API at `GET /v1/organizations/spend_limits/effective`. The next step sends the top spenders' IDs there in batches:

```python
effective_limits = client.beta.organization.spend_limits.effective.list(
    user_ids=["user_01AbCdEfGh", "user_01JkLmNoPq"], limit=100
)
```